**Per-owner repository limits on a Claude Tag Bundle**

The per-owner repository limits in the beta Claude Tag API (Claude Enterprise organizations only) bound how widely one Bundle's GitHub access can spread:

* GitHub organizations and personal accounts with access: 32
* Individually named repositories with write access, in any one of them: 5,000
* Read-only repositories, in any one of them: 5,000

They apply only to repository updates that add an entry. The totals include access that a read of the Bundle's repository lists leaves out, such as access to a personal account's repositories. Exceeding one returns `400` with `repository_limit_exceeded`.